While a florist arranges an order, the shop's assistant app asks the model for a one-token reply and throws it away, just so the long product catalogue stays cheap to resend. The developer would prefer not to request any text at all.

A prompt cache keep-alive request can set `max_tokens: 0` on the unchanged prefix. In Anthropic's runs on Claude Fable 5.1 on August 26, 2026, every such request that was answered refreshed the cache, and its response reported no output tokens. The runs of August 23, 2026 had done what the florist app does, sending `max_tokens: 1`. Per-session costs from the two dates agreed within 6% on the 20-issue triage schedules.

The app can switch to `max_tokens: 0` and send the request every 4 minutes, timed from the previous request's start. The refresh was observed for answered requests, so refusals still need handling.